**Avoiding a forced intermediary in MCP event delivery**

An intermediary that must run constantly, be trusted, and store both resume cursors and webhook secrets is a heavy thing to impose on a deployment. Most deployments would have needed one if the Model Context Protocol (MCP) Events extension had standardized just one way to deliver events and relied on proxies to emulate the rest. For that reason SEP-3415, the Events proposal dated 2026-10-05, turned down the proxy approach and specified poll, push and webhook directly in the extension.